**Q: Which Claude Desktop versions support `sshHostCommands`? Same on Windows?**

The minimum differs by platform. `sshHostCommands`, the setting that gives Claude Desktop SSH connections whose host is printed by a command, needs v3.6556.0 or later on macOS and Linux. Windows needs v4.16336.0 or later. On every platform you have to be signed in with a Claude account.

Windows adds two more conditions. Desktop must make the connection through the OpenSSH client, and the `command` value in each entry has to begin with the full path to the program. A bare program name such as `acme-dev create` therefore needs its full path written out on a Windows computer.